In a florist's delivery-routing tool, one variable named `id` is passed to every call, and the developer has lost track of which value belongs where when removing yesterday's address list.

File handling in Claude Managed Agents (beta) involves three kinds of ID. A file ID such as `file_abc123` goes in a resource's `file_id` and in downloads. A session ID such as `sesn_abc123` goes in the `scope_id` filter when listing a session's files, a filter that requires the `managed-agents-2026-04-01` beta header. A resource ID such as `sesrsc_01ABC...` is returned when a resource is added or listed, and it is the one used to delete a file from a session. In Python:

```python
resource = client.beta.sessions.resources.add(
    session.id,
    type="file",
    file_id=file.id,
)
client.beta.sessions.resources.delete(resource.id, session_id=session.id)
```

Removing the address list takes `resource.id`, not `file.id`.